A podcast-hosting company wants one agent run to have its player code on disk and also to reach GitHub through the tool server declared on the agent. Claude Managed Agents covers both needs in a single `client.Beta.Sessions.New` call from Go. The agent must already exist and declare the GitHub MCP server, with no auth on the agent itself.

```go
session, err := client.Beta.Sessions.New(ctx, anthropic.BetaSessionNewParams{
    Agent:         anthropic.BetaSessionNewParamsAgentUnion{OfString: anthropic.String(agent.ID)},
    EnvironmentID: environment.ID,
    VaultIDs:      []string{vault.ID},
    AsyncTools: anthropic.BetaManagedAgentsSessionAsyncToolsParamsUnion{
        OfEnabled: &anthropic.BetaManagedAgentsSessionAsyncToolsEnabledParams{},
    },
    Resources: []anthropic.BetaSessionNewParamsResourceUnion{
        {
            OfGitHubRepository: &anthropic.BetaManagedAgentsGitHubRepositoryResourceParams{
                URL:                "https://github.com/org/player",
                MountPath:          anthropic.String("/workspace/player"),
                AuthorizationToken: "ghp_your_github_token",
            },
        },
    },
})
```

Credentials appear in two places. The vault, a store of credentials for MCP server URLs, holds the GitHub MCP credential and is attached through `VaultIDs`. The mounted repository has its own `AuthorizationToken`, set inside the resource entry.